A team that wants to inspect each agent's activity in a multiagent session can do so through Anthropic's own Claude API or through a cloud platform. On AWS the options are Amazon Bedrock and Claude Platform on AWS, and on Google Cloud the option is Claude Models on Google Cloud (Anthropic managed). The feature is Claude Managed Agents session threads, and each of these four platforms offers it in beta.